`additionalProperties: false` goes on every object in a tool's schema when you mark that tool `strict: true` to replace forced tool use on Claude Sonnet 5.6. Strict tool use supports only a subset of JSON Schema, so also update the tool's schema keywords and the code that handles responses. Reserve `strict: true` for tools that need it. It can't be added to the MCP, computer use or browser use toolsets, which don't accept it.